**Group objects in the List RBAC Groups example response**

List RBAC Groups (`GET /v1/organizations/rbac_groups`) is a Claude API endpoint for Claude Enterprise organizations only, and it returns groups in the `data` array. In Anthropic's example 200 response, a group object has seven fields: `id`, `created_at`, `name`, `role_ids`, `source_type`, `type` and `updated_at`.

```json
{
  "id": "rbac_group_012rppKaSVsmTo6NqRDXQXNF",
  "created_at": "2024-10-30T23:58:27.427722Z",
  "name": "Engineering",
  "role_ids": [
    "rbac_role_016J8xVtKpDq3Wy9ZmN2hR4s"
  ],
  "source_type": "direct",
  "type": "rbac_group",
  "updated_at": "2024-10-30T23:58:27.427722Z"
}
```